**Q: One of our roles has `capability_access_all`. I'm assuming that means it has every feature and every model. Correct?**

That overstates it in two ways. According to the Anthropic Terraform provider's documentation for the `anthropic_rbac_role_permissions` data source, `capability_access_all` is a blanket capability-access mode that appears as the `action` of an `organization` grant. It grants every product-feature entitlement except one, `inference_hooks_inspection`. A role holds that entitlement only through its own permission row, so look for that row separately in the data source's `items` list. The mode also does not grant model-access entitlements. A role with `capability_access_all` therefore holds product-feature entitlements such as `chat`, but this mode gives it neither `inference_hooks_inspection` nor model access.